**I'm about to validate our plugin marketplace repo through the Plugins API. Is the result just pass/fail, or does it tell me what's wrong?**

It gives you detail. Validate Plugin Marketplace Repository (`POST /v1/organizations/plugin_marketplaces/validate_repository`, for Claude Enterprise organizations) returns a report that covers three things. First, it says whether `marketplace.json` is well-formed. Second, it names the plugins that a synchronization into claude.ai would skip, along with the reason for each one. Third, it lists the plugins that have warnings. Read the skipped plugins and their reasons to see what needs fixing before you connect the marketplace for real.